Twenty-five rows is the largest page Claude requests when listing individual rep actions from Common Room, since bigger pages exceed the response size. Such a listing happens in two situations only: the manager asks for it, or Claude needs five rows while preparing a one-on-one meeting. The request reuses the report's filters with `metrics: ["actions"]`, `groupBy: ["action"]` and a `limit` of no more than 25. The manager-report skill of the Common Room plugin calls this step the drill-down.